How soon an AI policy gap needs attention depends on its class. An ADVISABLE update can wait for the next policy refresh because its urgency is lower. A REQUIRED update calls for a decision ahead of the launch of the related use case, and calls for one immediately when the use case is already live. This timing appears in the Next steps checklist of the sweep report produced under the policy-monitor skill of the ai-governance-legal plugin (anthropics/claude-for-legal).